A ninth-grade biology teacher is preparing a unit on watersheds. She has a dozen web pages open, is pasting notes from each, and still needs a presentable worksheet. Anthropic presents two tools to teachers alongside Claude for Teachers that fit these jobs. For the research, there is Claude in Chrome: Claude reads pages on the web in Chrome, pulls the information she needs and compiles it without copying and pasting, while she works on something else. For the worksheet, there is Claude Design: she describes a handout, slide deck or worksheet, and Claude builds a design draft. The result is a draft, so she edits it and shares what is right for her class.